# Questions and Answers on Weekly Marketing Reporting

These answers describe the performance-report skill in Anthropic's marketing plugin, found in the GitHub repository anthropics/knowledge-work-plugins.

**What goes into the weekly report?**
It has four parts, built for a quick scan at a team standup. The top 3 metrics appear with week-over-week change. What worked this week and what needs attention each get 1-2 bullet points with data. This week's priorities close the report as 3-5 action items.

**A metric jumped this week. Is that a trend?**
One week is not enough. The skill defines a directional trend as a metric consistently going up, down or flat over 4+ periods. A one-time spike or drop is an anomaly, and the questions to ask are what caused it and whether it is repeatable.

**What other patterns deserve a look?**
Three more complete the skill's list of five. Inflection points mark where performance changed direction and prompt a check of what happened then. Seasonality covers predictable patterns by day of week, month or quarter. Leading indicators are the metrics that move first and predict future outcomes.

**Should every dashboard refresh weekly?**
No. The update cadence should match the decision cadence. The skill gives weekly as the example for content and real-time for paid.

**How should a dashboard look?**
It fits one page or screen and sends detail to an appendix. Its colors stay consistent: red for off track, yellow for at risk, green for on track.